# Case study: pruning skills in Claude Code with `/skill-doctor`

Marcus has collected many personal and project skills in Claude Code and suspects that several go unused. An idle skill isn't free, because every skill in the skill listing adds to the context on every turn.

His first attempt happens on his phone, over Remote Control. He types `/skill-doctor`, the command that reports skill cost and usage, and gets this reply:

```text
Skill usage reports are not available on this connection.
```

The command has to run in the terminal on the machine where the session is running, so he tries again at his desk. Two other conditions are already met: his Claude Code is v2.1.252 or later, and his session doesn't skip feature-flag fetching.

Reading the report, he notices that `/code-review` and `/debug` are absent. That is expected, since bundled skills and enterprise skills fall outside it. His own skills are there, and those in the listing that have never been invoked are flagged, with a note on where to turn them off. The report also names a plugin he hasn't used recently.

He doesn't work alphabetically. Among the skills that the report says where to turn off, he begins with those carrying the highest context cost.

One skill he decides to keep has a different problem: he has seen it activate on requests it wasn't meant for. For that he turns to description tuning in the skill-creator plugin, which generates should-trigger and should-not-trigger prompts, measures the hit rate, and proposes edits to the skill's description.